A session in Claude Managed Agents is the step that comes after `ant apply`. The `ant apply` command (CLI version 1.30.0 or later) reads an agent definition from a file, creates the agent in the Claude API once the plan is approved, and records the new resource's ID in the lockfile `claude-lock.json`. To put that agent to work, the developer then starts a Managed Agents session with it.